Users relying on billed classifier requests as a fallback were warned, starting in Claude Code 2.1.327, that this fallback is going away in an upcoming release. Once it is removed, every action it would have checked will either prompt for permission or be denied. The warning appears in the notice that Claude Code's auto mode displays about falling back to those billed requests.